# The organization model of Claude Platform on AWS

Claude Platform on AWS is Anthropic's API platform offered with AWS authentication and AWS Marketplace billing. Every sign-up through the AWS Console provisions a new Anthropic organization tied to the AWS account. That organization stands apart from any other that the company has with Anthropic, including a Claude Enterprise organization (a claude.ai chat plan) procured through AWS Marketplace. No in-place conversion exists, so a first-party Claude API organization cannot be turned into a Claude Platform on AWS organization.

The new organization inherits no API keys, workspaces, or Claude Console settings from a first-party organization. A migrating team creates workspaces again in the new organization and changes its applications to use Claude Platform on AWS authentication.

Independence also makes migration flexible. The old and new organizations can both serve traffic at once, which lets a team move workloads in stages instead of on a single cutover date. Their billing remains separate throughout. The existing organization keeps the billing it already has, while the new one is billed through AWS Marketplace in Claude Consumption Units instead of prepaid credits. Spend limits for the new organization are set in the Claude Console.

The date on which a workspace was created affects where its content is handled. Anthropic processes and stores content such as prompts and outputs on AWS infrastructure. Workspaces created before September 18, 2026, 00:00 UTC are the exception: for those, Anthropic might process and store the content outside AWS.